**`/goal` and `/doctor prompt-audit` in Claude Code 2.1.354**

`/goal` received three improvements in Claude Code 2.1.354. It takes up to 8,000 characters, up from 4,000. Claude stops sooner once the goal is met. It also says when only a limit such as "or stop after 20 turns" ended the goal. `/doctor prompt-audit` was improved in the same version to check saved memories and to find writing-style rules, such as "sacrifice grammar", that make Claude's writing worse.